A user profile is a record in the developer's Claude organization that stands for one customer, and creating it is the developer's part of setting up Linked billing (beta, Claude API) for that customer. The customer's part comes next. A person there clicks the "Link your Claude organization" button in the product, then approves the developer's OAuth app on Claude's approval page. That person must have the Admin or Billing role in the customer's Claude organization, and may also set a monthly spend cap for the app.